**Q: What type of object comes back when I fetch a tunnel by ID from the Claude API?**

You get a `BetaTunnel` object, which represents an MCP tunnel. That is the return type of Get Tunnel, the endpoint at `GET /v1/tunnels/{tunnel_id}`, where `tunnel_id` is the tunnel's `tnl_...` ID. In the example 200 response, the object's `type` field holds the value `"tunnel"`.

Get Tunnel sits in the Tunnels API, which is in research preview. Your request needs the header `anthropic-beta: mcp-tunnels-2026-06-22`, and the API may change without a deprecation period, which matters if you hard-code the shape of `BetaTunnel` in your own types.